While going through messages that Anthropic flagged for her organization, a support operations lead finds one whose content is missing. She asks her engineer whether the API explains the gap.

It does. In the review endpoints of Anthropic's beta Compliance API, the type `BetaComplianceReviewContentUnavailableReason` states why a message's content isn't returned. Its value is one of two variants:

```
BetaComplianceReviewContentUnavailableReason = BetaComplianceReviewContentNotCaptured or BetaComplianceReviewStoredCopyUnavailable
```

The engineer can therefore have their tool check which of the two it received, `BetaComplianceReviewContentNotCaptured` or `BetaComplianceReviewStoredCopyUnavailable`, and display that reason in place of the empty content. The lead then sees the stated cause next to the flagged message, without having to guess whether her tool failed.